The `supplier-selection` skill in Anthropic's StockPilot workshop contains a table of overrides for the workshop's simulated suppliers, recording quirks that are not in the catalog data. SUP-02 Alpine Wholesale is closed Dec 20 – Jan 3, SUP-04 Sierra Outfitters has an unlisted 3% price break at 250+ units, and SUP-09 Summit Source rejects orders below its minimum order quantity. The stated lead time of SUP-07 Ridgecrest Imports should not be relied on for an urgent order. Claude is told to apply overrides after computing the score and to say so in the rationale if one changes the pick.